**Q: Startup sequence for Zoom Video SDK on Windows, in C++?**

A: Follow the five steps of the VSDK_SkeletonDemo sample, as the Zoom plugin for Claude lays them out: create the SDK object, initialize it with the domain, register your delegate, join the session, then run the Windows message loop. In the code, `myDelegate` is your delegate object and `ctx` is the session context.

```cpp
IZoomVideoSDK* sdk = CreateZoomVideoSDKObj();

ZoomVideoSDKInitParams params;
params.domain = L"https://zoom.us";
sdk->initialize(params);

sdk->addListener(myDelegate);

ZoomVideoSDKSessionContext ctx;
ctx.sessionName = L"session";
ctx.token = L"jwt";
ctx.audioOption.connect = false;
sdk->joinSession(ctx);

while (running) {
    MSG msg;
    while (PeekMessage(&msg, NULL, 0, 0, PM_REMOVE)) {
        TranslateMessage(&msg);
        DispatchMessage(&msg);
    }
    Sleep(10);
}
```

Note that the delegate is added before `joinSession` is called, and that the plugin's samples guide marks the final message loop as CRITICAL.